**Q: I'm new to purchasing and have to review the quote request emails that Claude for Manufacturing drafts. What should be in each one?**

The plugin's `supplier-quote-request` skill specifies seven items for every supplier email draft:

- the addressee
- a subject that includes the event reference
- the package title and drawing revision
- the response due date
- who to send the bid to
- the technical contact
- a line saying that the bid must follow the mandated format in the package

The package here is the RFQ (request for quote) package, which the buyer adds as an attachment. Each draft is addressed to one supplier only, so you will review a separate email for every supplier being asked.